# What an approver looks for in a Claude Tag Terraform change

An approver of Terraform changes for Claude Tag (a beta API, for Claude Enterprise organizations only) can sort a diff by what it does outside Terraform. Consider a change request with four edits.

**A workspace block is deleted.** Dropping `anthropic_beta_claude_tag_slack_workspace` ends Terraform's management of the Slack workspace. Its settings remain.

**A Bundle target block is deleted.** `anthropic_beta_claude_tag_bundle_target` attaches a Bundle to a channel or workspace, so destroying it detaches that Bundle.

**An `environment_id` line disappears from a channel's `settings`.** The approver reads `settings.environment_id` from the channel's data source. If it shows the `ccpool_` ID of a restricted runner pool, the line has to come back:

```hcl
settings = {
  environment_id = "ccpool_..."
}
```

The ID is a placeholder, and the channel's other settings are left out of this excerpt. Without the line, the apply ends in `runner_pool_restricted`, and every other edit to that resource goes unstored. A first apply or an apply of `settings = {}` fails the same way.

**The `slack` argument of a channel resource changes.** This small diff replaces the resource. The old channel leaves Claude Tag irreversibly, and its sessions, memory and configuration that Terraform doesn't show, such as the plugin list, never reach the new channel. The approver asks whether the author inspected the old channel in claude.ai and exported the transcripts worth keeping, which name the channel by its agent ID.

A last question concerns the destination. If the new channel is already set up, the apply counts as a first apply: any of `enabled`, `instructions`, `model`, `environment_id` or `guest_policy` missing from the block is cleared there.